### Can I train Claude on its own flawed summaries, labeled "bad"?

*I have the source contracts plus Claude's weak output for each one. Seems like enough for fine-tuning.*

You are missing the corrected versions. A fine-tuning dataset for legal summarization should contain the original legal documents alongside your corrected summaries of them. That pairing is what teaches Claude the behavior you want: each document is matched with the summary it should have received. Claude's weak output is useful for spotting which documents belong in the dataset, and the next job is to write a corrected summary for each of them. Fine-tuning Claude is currently available only through Amazon Bedrock.